**`scripts/bootstrap` and `scripts/build-provider`**

`scripts/bootstrap` and `scripts/build-provider` are the two scripts that set up the anthropics/terraform-provider-anthropic repository for development. They are run in this order:

```sh
$ scripts/bootstrap
$ scripts/build-provider
```

Together they install all the required dependencies and build the binary of the Anthropic Terraform provider. The resulting provider binary is placed in the root directory of the repository.